A project can come up in a public council or board meeting well ahead of any formal solicitation, often months before one is published, according to a Claude marketplace listing for sellers to US state and local government. The listing makes such meeting discussions searchable and calls them pre-RFP signals, meaning signs of a project that precede a request for proposals. The product that offers this search is Civic IQ.